# Worked Example: One Bug Report Through the Email-Agent Demo

This walkthrough follows the `forward_bugs_to_engineering` action, a TypeScript example template in the email-agent demo of the anthropics/claude-agent-sdk-demos repository. An action is a one-click operation whose parameters the chat agent fills in. Suppose a customer wrote an email titled "Export button does nothing", and the action runs with these parameters:

```typescript
{ emailId: "msg-123", priority: "P1 - High", affectedFeature: "CSV export" }
```

Because `reproducible` was not supplied, the handler's destructuring sets it to false:

```typescript
const { emailId, priority, affectedFeature, reproducible = false } = params;
```

The forwarded message therefore shows "Unknown" on its Reproducible line. It would show "Yes" only for a true value, and it never shows "No".

After fetching and analyzing the email, the handler sends the forward to a fixed address, `engineering@company.com`, held in `engineeringTeam`:

```typescript
await context.sendEmail({
  to: engineeringTeam,
  subject: `[${priority}] Bug Report: ${affectedFeature} - ${email.subject}`,
  body: forwardBody
});
```

Here the subject becomes "[P1 - High] Bug Report: CSV export - Export button does nothing". The body lists the priority, the affected feature, reproducibility, the reporter from `email.from_address` and the report date from `email.received_at`. The AI analysis follows, then the customer's original subject and body in full. A closing line asks engineers to update the Linear ticket and tag in `#eng-bugs`. That line is only text, and the handler contacts neither Linear nor Slack.

The user then sees a success notification, "Bug report forwarded to engineering team". Its priority is "high" because this bug's priority begins with "P1". A P0 bug gets the same treatment, while P2 and P3 bugs produce a "normal" notification.

The returned `ActionResult` has `success: true`, the message "Bug report forwarded to engineering team with P1 - High priority", and a `data` object carrying `priority`, `affectedFeature` and `originalSender`, which is the customer's address.